Running `/claude-api migrate` with a plain-language request tells Claude to update a codebase for a newer Claude model. The command is a subcommand of `claude-api`, an open-source Agent Skill that supplies Claude with reference material for the Claude API and Claude Managed Agents (beta). The words after `migrate` describe the job:

```text
/claude-api migrate this project to the latest Claude Opus model
```

While it edits, the skill states what each change is and gives the reason behind it.